# The iOS Entry Point in the Zoom Plugin's Meeting SDK Skill

Anthropic's knowledge-work-plugins repository on GitHub includes a partner-built Zoom plugin, a Claude plugin for planning, building and debugging Zoom integrations. One of its skills is `meeting-sdk`, which deals with the Zoom Meeting SDK, and that skill keeps a folder of reference pages. The page for Apple's mobile platform is `references/ios.md`, titled "Meeting SDK (iOS) Pointers."

This page is short by design. It describes itself as a quick starting point for iOS Meeting SDK questions, to be read before diving into the deeper iOS references. Its first instruction is to open the iOS skill file at `../ios/SKILL.md`.

To show the kind of question it anticipates, the pointers page lists three that are common on forums:

1. How do I initialize the iOS Meeting SDK?
2. What permissions/entitlements do I need for camera/mic?
3. How do I customize UI vs default UI?

The three cover setup, access to the camera and microphone, and the choice between the default meeting interface and a customized one.

At its end, under the heading "Next," the page names sibling files in the same references folder. A developer who also works on Android is sent to `android.md`, which holds the Android equivalents of the iOS pointers. Two further files, `authorization.md` and `signature-playbook.md`, cover auth and signature concepts. Those concepts are shared across platforms, so an iOS developer and an Android developer consult the same two files for them, while each has a separate platform page.